**An assistant-generated snippet uses `results()`. Trust it?**

*So a coding assistant wrote me some PHP for reading a Claude Message Batch, and it ends with `$all = $client->messages->batches->results($batch->id);`. It looks plausible, but I can't find that method anywhere. Am I missing something?*

You aren't missing anything: `results()` doesn't exist on `$client->messages->batches` in the Claude PHP SDK. The only results method is `resultsStream($batch->id)`, and you iterate its return value with `foreach`. To end up with the single array that the snippet was aiming for, build it yourself:

```php
$all = [];
foreach ($client->messages->batches->resultsStream($batch->id) as $entry) {
    $all[$entry->customID] = $entry;
}
```

Run this once `retrieve($batch->id)` reports `processingStatus === 'ended'`. Keying the array by `customID` also deals with the fact that entries arrive in any order.